Dale runs IT for a small engineering office where everyone uses Windows. To keep one master copy of the team's Claude Code setup, he placed the project's agents, commands and `.mcp.json` file on the office file server and linked to them from each project folder. He needed to know what makes those linked files load on a colleague's PC.

Folder trust is what decides it. On Windows, Claude Code 2.1.354 (December 21, 2026) changed project agents, commands and `.mcp.json` files that link to a network share so that they load once the folder is trusted.

Dale's instructions to the office are short. Each person runs `claude --version` to confirm 2.1.354 or later, opens Claude Code in the project, and trusts the folder in the folder trust dialog at launch. The linked files then load.